**Which hand edits the Ruby SDK generator leaves alone**

Code placed in `lib/anthropic/helpers/` or in `examples/` is never touched by the code generator. Elsewhere, a manual patch survives the next generation but may collide with what the generator changes, producing a merge conflict. The distinction matters because a generator produces most of the code in anthropics/anthropic-sdk-ruby, the repository of the Anthropic SDK for Ruby.